**If I POST to `/domains` again with a changed body, does Claude Tag edit my existing entry?**

*I figured the collection URL worked like an upsert, since I never see a separate verb for edits.*

It adds an entry. The Claude Tag API (beta, Claude Enterprise organizations only) uses `POST` for adding and for updating a Bundle's domain entries, which are its allow and block rules, and the path tells the two operations apart:

```
POST /domains               adds a domain entry
POST /domains/{domain_id}   updates a domain entry
```

Both paths follow `https://api.anthropic.com/v1/organizations/claude_tag/bundles/{bundle_id}`. To change an entry, put its ID in the URL. Either request returns the entry, so you can save the `id` from the add response and use it as `{domain_id}` for later edits.